**Headers that stay constant across platforms for usage analytics**

Moving a token usage query from the Claude API to Claude Platform on AWS or to Google Cloud (Anthropic managed) changes the host and the credentials, but two headers in Anthropic's example requests do not change. For the beta endpoint Get Token Usage By Dimension (`GET /v1/organizations/analytics/usage`), the version header is set to `2026-10-21` and the beta header is set to `analytics-usage-cost-2026-08-24`:

```http
anthropic-version: 2026-10-21
anthropic-beta: analytics-usage-cost-2026-08-24
```